**Q: A friend told me my work contact details might be in Leadfeeder's database, the one behind its Claude connector, and that individuals can ask to be taken out. Is she right, and where would I go?**

She is right that individuals can ask. Leadfeeder, which provides business contact data from its B2B database, says in its Claude marketplace listing that individuals can request removal, object to processing, or opt out. It gives two routes: visit https://privacycockpit.leadfeeder.com/ or contact privacy@leadfeeder.com. Both are offered for all three kinds of request. To read more about how Leadfeeder handles personal data, it points people to its Privacy Center at https://www.leadfeeder.com/privacy/privacy-center/.